**My understanding is that only the host can set up human-typed captions with Zoom's Windows Meeting SDK. Is that correct, and what does the host call?**

That matches the Zoom plugin's Windows example in Anthropic's `knowledge-work-plugins` repository, which labels manual closed captions "Host Only". Manual captions are the kind that an assigned person types, as opposed to automatic live transcription. The host makes two calls on `IClosedCaptionController`: first `EnableCaptions(true)` to enable the captions feature, then `EnableMeetingManualCaption(true)` to enable manual caption mode. Both results are checked against `SDKERR_SUCCESS`, and `g_captionController` is the controller pointer.

```cpp
SDKError err = g_captionController->EnableCaptions(true);
if (err != SDKERR_SUCCESS) {
    std::cerr << "Failed to enable captions: " << err << std::endl;
}

err = g_captionController->EnableMeetingManualCaption(true);
if (err != SDKERR_SUCCESS) {
    std::cerr << "Failed to enable manual captions: " << err << std::endl;
}
```